**We reconcile accounts every day and also close monthly. Can I use month-end-closer for both jobs?**

Use it for the monthly close only. The month-end-closer component of the Month End Closer plugin, listed in the Claude marketplace, is meant for period-end close and is described as not for daily reconciliation. Its job is to run the month-end close for an entity, which covers accruals, roll-forwards and variance commentary. Once that work is done, it stages the close package for controller sign-off, so the result goes to your controller for approval. Your daily reconciliation falls outside what this component is intended to do.